**Planning an MCP tunnel upgrade behind a forward proxy: is bumping the release enough?**

*Months ago I added our forward proxy's CA to the Claude Enterprise MCP tunnel stack images and pinned them. I expect the upgrade to bring in fresh images by itself.*

It won't. An upgrade keeps whichever digests you pinned, so the deployment would still point at your old custom images. Before each upgrade, build the images again on the new release and pin the digests that this build produces.

Only the five steps for adding the forward proxy's CA to the images need repeating, and pinning the digests is part of them. On Helm with your own registry, the pinned values are the `digest` settings under `gateway.image` and `tunnel.client.image`.